**`type` in a Claude Approvals classifier's `outputs`**

In Claude Approvals (public beta, Team and Enterprise plans), a custom classifier's `def.yml` lists the answers that the model can give under `outputs`, and every output needs a `type`. The type sets which other keys are required and which operators a rule's condition can use:

- `criteria` needs `values`, a list of words, and works with `=` and `!=` only.
- `ordinal` needs `values` ordered least first and works with all six operators.
- `numeric` needs `min` and `max` as whole numbers and works with all six operators.

```yaml
outputs:
  risk: { type: ordinal, values: [low, medium, high] }
```